**Q: I thought an organization could only have one Claude Code managed-settings document for everybody. Is that right?**

No. An organization can serve Claude Code managed settings in either of two modes: a single organization-wide settings document, or group-based profiles, where user groups are mapped to settings profiles. The choice between the two is the serving mode.

When the serving mode is switched from one to the other, the Claude Compliance API records the activity `org_claude_code_managed_settings_mode_updated`. To see whether your organization has made that switch, filter the activity feed on it:

```
GET /v1/compliance/activities?activity_types[]=org_claude_code_managed_settings_mode_updated
```